**Q: I've estimated jobs here for years. If I give Claude for Manufacturing my ballpark for setup time, it still gets flagged as a guess rather than plant data, right?**

Yes. The plugin's `onboarding` skill requires every setup and tool-change figure to carry one of two labels, `basis: measured` or `basis: assumed`. An estimator's ballpark is recorded as assumed and never as plant data. The skill's stated reason is a past case: an assumed 0.5-minute tool change once explained a 36% hours gap, and nobody could see that the figure was a guess. These figures belong to the machining data from which the `quote-build` skill derives hours.